Avoiding a wasted attempt on every later turn is a reason to change how a conversation is routed after a decline. A Claude model that refused earlier in a conversation is likely to refuse again, so each new turn sent to it may need both a refusal and a separately charged retry. Routing later turns directly to the model that answered removes the first attempt, though the original model no longer serves those turns. Claude Platform's refusals and fallback pricing calls this staying on the fallback model.